Spending QuickDesign credits currently requires the `quickdesign` command-line tool, because the remote MCP server does not yet offer paid generation. QuickDesign is holding that capability back until its OAuth path is stable, and the quickdesign skill instructs Claude that MCP-on-web users should not be promised it in the meantime. The deferred set is Phase 2, which includes `quickdesign_image_generate`, `_video_generate` and `_ad_creator_generate`.